`MCP_TIMEOUT`, the environment variable that raises Claude Code's startup time limit for MCP (Model Context Protocol) servers in milliseconds, didn't solve every timeout on older releases. Before Claude Code v2.1.299, some connections to HTTP servers that were up timed out at startup no matter what value the variable held. If you run one of those versions and a working HTTP server still times out after you raise the limit, for example with `MCP_TIMEOUT=120000 claude`, update Claude Code.